**How to Start an AI Opportunity Scan with `ai-readiness`**

The `ai-readiness` skill belongs to the private-equity plugin in Anthropic's anthropics/financial-services repository. It suits a quarterly portfolio review, an annual planning cycle, or a decision about which companies receive AI investment first.

**Invoke it.** Use one of its trigger phrases: "where should we deploy AI", "which portcos are ready for AI", "AI quick wins", "AI across the portfolio", "AI opportunity scan" or "AI readiness". A "portco" is a portfolio company.

**Say where the materials are.** The skill instructs Claude to ask about location instead of assuming one, and to offer three routes:

- MCP servers, reaching a data room, SharePoint, Google Drive, or a portfolio-ops database if one is connected
- Local files, given as a folder path on disk holding quarterly decks, financials and board packs
- File uploads of PDFs, PowerPoint or Excel dragged into the conversation

**Let Claude pull the documents.** After connecting, Claude gathers quarterly updates, board decks and financials for the whole portfolio or a subset. From these it extracts five things per company: sector, revenue, headcount by function, any tech stack mentioned, and AI or automation initiatives already in flight.

**Have two answers ready.** When the documents leave them unclear, Claude is told to ask two questions at the outset. One is the hold period remaining for each company, since AI payback matters less 12 months from exit. The other is whether any portfolio company has already deployed something that worked.

**Expect a shorter result for one company.** Supplying a single company does not stop the scan. Claude still runs it and leaves out only the cross-portfolio ranking.